In a rack at the back of a film post-production house sits a Kubernetes cluster that the studio installed and maintains itself. A new pod will send subtitle drafts to Claude for cleanup. The engineer has no extra identity software on the cluster and is unsure what the pod could show to prove who it is.

The Kubernetes option of Workload Identity Federation (WIF) matches this case. WIF authenticates workloads to the Claude API with short-lived identity tokens from your own identity provider. Its Kubernetes option targets self-managed clusters, and the credential it uses is the projected service account token, which is native to the cluster. The guide for it is "Use WIF with Kubernetes".

That credential differs from a JWT-SVID, the token that SPIRE issues for a workload's SPIFFE identity. JWT-SVIDs belong to the SPIFFE option of WIF, which applies where SPIRE Agent or another SPIFFE implementation is deployed.